**A test set of opening messages cannot exercise preserved thinking**

Consider a sample built from the first request of each conversation. The Claude API will report no dropped thinking for it, yet the result is empty, since a first request carries no earlier `thinking` block for the prefix check (the test that history before a block is unchanged) to examine. The same blind spot appears with brief turns that returned no thinking and with a harness that removes thinking from history. The figure that exposes all three cases is the replayed-thinking count, which should be read before the drop count each time.